Access tokens used for message reads in the Safety Cases API (beta) on Claude Platform face two limits. First, a token with the `flagged_messages:read` scope can open a message only when one of the organization's Safety Cases lists it. Second, it can't open a message that was sent with a user profile, and the attempt ends in a 404 error. In that second situation Anthropic writes the message's Transcript file to the workspace's Case bucket, on the condition that the workspace has such a bucket.